Dmitri administers cloud accounts for a university lab. He holds three AWS values, an access key ID, a secret access key and a session token, and he cannot tell where each belongs in a curl command that follows a research agent's activity.

The call he needs is the beta Stream Events endpoint for Claude Managed Agents sessions on Amazon Bedrock, signed with AWS Signature Version 4 (SigV4). In Anthropic's curl example, the key ID and secret go together in `--user`, joined by a colon, while the session token travels separately in the `x-amz-security-token` header:

```bash
--aws-sigv4 "aws:amz:$AWS_REGION:bedrock" \
--user "$AWS_ACCESS_KEY_ID:$AWS_SECRET_ACCESS_KEY" \
-H "x-amz-security-token: $AWS_SESSION_TOKEN"
```

Dmitri sets `AWS_ACCESS_KEY_ID`, `AWS_SECRET_ACCESS_KEY`, `AWS_SESSION_TOKEN` and `AWS_REGION` in his shell, then adds these lines to his GET request for `/anthropic/v1/sessions/$SESSION_ID/events/stream`.